Every night a music retailer needs thousands of instrument listings retagged, so a developer moves the job from one-at-a-time calls to queued submission at `/v1/messages/batches`. The organization has legacy zero data retention (Legacy ZDR), and she expects the queued data to be handled like the rest.

Batch processing is rated "No" for ZDR in the Claude API feature eligibility tables. Under Legacy ZDR or Enterprise Frontier Safeguards ZDR (EFS ZDR, in beta), two rules apply to a "No" feature unless the Details column says otherwise. The API can't be relied on to block it, and the data it handles falls outside the arrangement and follows the feature's documented retention policy. For batches, that policy is 29-day retention.

The Details column matters here too: under EFS ZDR or with Anthropic Human Review off, the Batch API refuses new batches for some organizations.